Confidence interval bars accompany the headline score in a hillclimb eval report on Claude Platform, and that headline is the test split. The `summary` object of `state.json` can hold up to three `SplitScore` values, in `test`, `val` and `train`, none of them required. A reader also needs to know which metric those numbers measure. Its id, which doubles as the source of the score-by-split chart's title, goes in `headline_metric` inside `summary`.